**Q: Our survey item averaged 3.5. My manager reads that as "people feel mildly okay about it." Going by Anthropic's synthesize-research skill, is that a safe reading?**

Not from the average alone. The synthesize-research skill in Anthropic's product-management plugin uses that very number as a warning: a 3.5 average "could mean everyone is lukewarm or half love it and half hate it." It says to look at the shape of responses, not just averages. A bimodal distribution, with lots of 1s and 5s, tells a different story than a normal distribution, with lots of 3s. Your manager's reading fits one of the possibilities, and the distribution of the individual scores will show which one you have.